A newsroom's headline-suggestion tool tweaks its agent per desk, giving sports and politics their own prompts for each run. To remember where each customized run came from, the developer keeps a separate lookup table that links runs to the original agent.

Claude Managed Agents already records that link. For a session created with `agent_with_overrides`, the form that replaces parts of an agent's configuration for a single session, the response's `agent` object shows the configuration after the overrides. Its `id` and `version` still identify the base agent.

```python
session = client.beta.sessions.create(
    agent={
        "type": "agent_with_overrides",
        "id": agent.id,
        "version": agent.version,
        "system": "Suggest headlines for the sports desk.",
    },
    environment_id=environment_id,
)
```

After this Python SDK call, the returned `agent` carries the sports prompt alongside the base agent's `id` and `version`. Overrides do not modify the agent resource or create a version, so two sessions with the same `id` and `version` can have different configurations.